Before brand guidelines can be synthesized, the inputs have to be sorted and analyzed. In Tribe AI's Brand Voice plugin for Claude Cowork, every available source is first identified and classified, whether it is a discovery report, a document or a transcript. Analysis work is then handed off, only as needed, to two agents named document-analysis and conversation-analysis. Both steps come from the guideline-generation skill, whose instructions Claude is told to follow when the user runs `/brand-voice:generate-guidelines`.